**Big model at low effort, or small model at high effort?**

Neither pairing wins by rule on the Claude API. On one workload the bigger model with effort turned down may be both quicker and better, while on another the reverse may hold. Picking a model first and tuning its effort afterward can miss the stronger pairing. For that reason latency tuning crosses model choice with effort level and thinking setting in a single joint search over what a measured latency search calls configurations.